`amount="75000"` in a Claude Enterprise Spend Limits API call is a decimal string counted in minor currency units. With USD, the minor unit is the cent, so this value is a cap of $750.

```python
spend_limit = client.beta.organization.spend_limits.set(
    scope={"type": "user", "user_id": "user_01AbCdEfGh"}, amount="75000"
)
```

The Python SDK call above passes the amount as a string rather than a number. The Usage and Cost Analytics API follows the same convention for `cost.amount`, which is expressed in minor units of the same row's `cost.currency`.